**Telling the auth script which region to use**

Lucía runs IT for a consultancy with offices in Madrid and Toronto. Both offices use the same script to print search auth headers for Claude Desktop on 3P (third-party), and she has been editing a copy per office to change one word.

The `headersHelperArgs` field of a `managedMcpServers` entry removes the copies. It is a string array passed to the `headersHelper` script, one argument per array entry, in order. Left unset, the script runs with no arguments.

```json
{
  "name": "web-search",
  "server": "websearch",
  "provider": "exa",
  "headersHelper": "/opt/consult/auth.sh",
  "headersHelperArgs": ["--region", "eu"]
}
```

An argument cannot be empty or contain a double quote, a percent sign or a control character. Lucía also keeps the API key itself out of the array, because arguments are visible in the app log and to other processes on the device.